**Q: Doesn't the Claude Cookbook "Tool evaluation" notebook fire all its tasks concurrently? I'm trying to find the thread pool.**

You won't find one. The notebook, published September 10, 2025, is billed as running parallel agent evaluations, but its Python `run_evaluation` function processes tasks one after another. It reads the XML evaluation file with the helper `parse_evaluation_file`, then loops:

```python
tasks = parse_evaluation_file(eval_file)

results = []
for i, task in enumerate(tasks):
    print(f"Processing task {i + 1}/{len(tasks)}")
    results.append(evaluate_single_task(task, tools, i))
```

The helper `evaluate_single_task` runs a fresh agent loop on one task's prompt with the given tools and returns a dictionary with the score, duration, tool calls, summary and feedback. Each task is handled independently with its own conversation, and the next one starts only when the previous call has returned.